A developer at a marketing-copy service on Amazon Bedrock has found a client on Anthropic's list of qualifying companies and pasted a screenshot into a ticket. She now needs a formal way to tell Anthropic who the client is and that she checked.

Enterprise Frontier Safeguards (EFS), which keeps retained prompts and responses in customer-controlled storage, handles both in one beta call. The platform creates a user profile, which identifies the end customer to Anthropic, and attests that the customer is on the eligibility list. With the Anthropic Python SDK:

```python
client = anthropic.Anthropic()

profile = client.beta.user_profiles.create(
    name="Example Co",
    policy_attestations={
        "efs_edc_20261119": {
            "type": "list",
            "eligibility_list_id": "elst_011CZkZEw1jJdr7oATSiWoB2",
        },
    },
    betas=["platform-efs-attestation-2026-11-05"],
)

print(profile.id)
```

`eligibility_list_id` takes the `elst_` ID of the newest list, the one she searched. The returned profile ID starts with `uprof_`, and she should store it for later onboarding steps.